`stop_reason: "tool_use"` in a Claude Messages API response signals that Claude is calling a tool. The application responds by running that tool and returning its result to Claude. The response may also contain a server tool call that has no result block yet, and such a call completes in a later response. When a request enables Resumable Messages (beta), follow that feature's steps for this stop reason instead.